**cookbook-audit: code presentation anti-patterns**

The cookbook-audit skill in Anthropic's claude-cookbooks repository names four anti-patterns in how a notebook presents code:

- Code blocks without explanatory text before them.
- No explanation of what was learned after running code.
- Comments that explain "what" the code does, since code should be self-documenting.
- Over-explaining obvious code.

The skill states the preferred pattern as context before code, insights after code, and comments that explain "why".